# Decision guide: which traffic does a tenant restriction cover?

Claude for Government tenant restrictions let an agency's proxy inject the `Anthropic-Allowed-Tenant-Ids` header so that only listed tenants can be used from the agency's network. These cases show when the feature meets a need and when it does not.

**A contractor holds accounts in several agencies' Claude for Government tenants, and work from your network should stay in yours.** The header fits. Requests passing through the proxy are refused when they authenticate as a tenant that is not listed.

**You want to control whether staff can open `claude.ai`.** The header does not help. It applies to Claude for Government traffic only and has no say over access to `claude.ai`.

**You wonder whether a personal Claude account could enter Claude for Government.** It cannot. Personal accounts use `claude.ai`, a different host from the Claude for Government service. The separation works in both directions: a Claude for Government account cannot sign in to `claude.ai` either.

**Some devices reach Claude for Government without crossing the proxy.** Their requests carry no header, and a request without the header is unrestricted. Combine the feature with the controls you already use to route managed devices through the appliance.

**You are thinking of blanking the header's value to lift the restriction.** That breaks access. A header that is present but empty causes HTTP 400 with `tenant_restriction_header_invalid`. Only a request with no `Anthropic-Allowed-Tenant-Ids` header at all goes unrestricted.